# Code Review: Removing the Name from an External Storage

A pull request adds a shell step that strips the display name from an External Storage, the Claude API's beta resource for a bucket in the organization's own cloud account. It calls Update External Storage, `POST /v1/organizations/external_storage/{external_storage_id}`, the endpoint that renames storage or clears its name. The submitted body was:

```bash
-d '{"display_name": ""}'
```

**Comment 1: an empty string is not a valid name.** The `display_name` parameter has a minimum length of 1 and a maximum of 255, so `""` falls outside the allowed range. Clearing the name takes a JSON null. Since `display_name` is the only body parameter, the whole body is `{"display_name": null}`.

**Comment 2: the status check can go.** The script skipped any storage whose status was `pending_configuration`. Update External Storage works in every status, so the name can be cleared or changed for that storage too.

**Comment 3: send the beta header.** The draft left out `anthropic-beta`, the header that lists beta names. Add `efs-2026-10-01`. The `anthropic-version` header is optional for this endpoint, and the revision sets it to `2026-10-21`.

The revised step:

```bash
curl https://api.anthropic.com/v1/organizations/external_storage/$EXTERNAL_STORAGE_ID \
    -H 'Content-Type: application/json' \
    -H 'anthropic-version: 2026-10-21' \
    -H 'anthropic-beta: efs-2026-10-01' \
    -H "Authorization: Bearer $ANTHROPIC_API_KEY" \
    -d '{"display_name": null}'
```

Note that `null` appears without quotation marks. With quotes, `"null"` would be a four-character string and not a request to clear the name.